**Splitting a tunnel rollout into two task lists**

Planning how to connect an agent to private MCP servers yields two lists of tasks. One list is done in the Claude Console: make the tunnel, register a CA (certificate authority) certificate, fetch the tunnel token, attach the servers to the agent. The second is done in your network, where Helm or Docker Compose runs the software called the tunnel stack. Together they form an MCP tunnels deployment, in research preview on Claude Platform.